One supported connection in the Claude for Manufacturing plugin depends on a server running locally on the user's own machine, and it works only while a desktop application is open with a document. The switch for it sits in that desktop app under *Preferences → General → API*. As written in `known-systems.md`, the setting to enable is **Fusion MCP Server**, and the application is Autodesk Fusion.